To read how many output tokens per minute a Claude model group is configured for, find the pair whose `type` is `output_tokens_per_minute` and take its `value`. The same approach works for other limiters, including `input_tokens_per_minute` and `requests_per_minute`. The Rate Limits API in the Claude Admin API places these `{type, value}` pairs in the `limits` list that each rate limit group carries.